# Scenario: adding a new business unit to a parent organization

A company enrolled in Claude's centralized management (in beta on Enterprise plans) is taking in a business unit that has its own Team plan and its own email domain. The parent organization represents the company, and the Team plan will become one of its child organizations. A parent admin works through the console at admin.claude.com in this order.

The domain comes first, because inviting a Team plan is self-serve only when it is on one of the parent's verified domains. On the Domains page the admin selects "Add domain" and verifies it, knowing that a verified domain can belong to only one parent organization. All child organizations share the domains on this page.

A domain without an identity provider has no SSO sign-in, so the admin routes it next: the pencil icon in the SSO sign-in at column, a selection of the provider the domain should sign in through, then "Save". Sign-in changes as soon as the save happens.

On the Organizations page, the admin selects "Invite" under Merge organizations. Had the unit run a Claude Enterprise organization, this step would have meant contacting the account team. The page lists each child organization with its type and ID.

The company's network uses tenant restrictions, a list of allowed organization IDs. The parent's ID doesn't cover its children, so the Team organization's ID belongs on that list next to the parent ID from the General page.

Finally, a parent owner gives the unit's IT lead a parent role through "Add admin" on the Admin roles page, which lists everyone who administers the parent.